The `task_budget` object belongs inside `output_config` on a Messages API request. It gives a supported model, such as Claude Sonnet 5.6, a token target for a full agentic loop. The target is advisory, and the API does not halt Claude once the number is reached. The enforced limit is `max_tokens`, which caps each individual request. Task budgets are in beta and need the `task-budgets-2026-03-13` header, as this Python SDK call shows:

```python
import anthropic

client = anthropic.Anthropic()

with client.beta.messages.stream(
    model="claude-sonnet-5-6",
    max_tokens=128000,
    output_config={
        "effort": "high",
        "task_budget": {"type": "tokens", "total": 40000},
    },
    messages=[{"role": "user", "content": "Find the cause of the failing build."}],
    betas=["task-budgets-2026-03-13"],
) as stream:
    response = stream.get_final_message()
```